A bedtime-story app on the Claude API scores "charm" with a grading model, and the publisher refuses to let that score guide prompt changes. The developer had an editor label 40 stories independently. On the obviously delightful and obviously flat ones, the model matched the editor 72% of the time.

The benchmark for calibrating an LLM judge (a model used as a grader) against human labels is roughly 90% agreement, and it applies to clear-cut cases. At 72% on exactly those cases, this judge is well below it, so its prompt needs another iteration before its scores can steer changes.

Revise the judge prompt, compare its verdicts with the editor's labels again, and report the new agreement. That reported number is what lets a cautious owner like this publisher trust a judge-graded taste metric at all.